**Replacing a hand-typed list of Claude models**

Priya maintains an internal chat tool with a dropdown of Claude models. She typed the names into a config file months ago, and she only learns the list is stale when a colleague asks why a newer model is missing.

The Claude API has an endpoint built for this question. List Models, called as `GET /v1/models`, lists available models, and its response can be used to determine which models are available for use in the API. More recently released models are listed first, so a dropdown filled in response order puts the newest choices at the top.

```bash
curl https://api.anthropic.com/v1/models \
    -H 'anthropic-version: 2026-10-21' \
    -H "Authorization: Bearer $ANTHROPIC_API_KEY"
```

Priya deletes the config file and fills the dropdown from the `data` array, showing each model's `display_name` and storing its `id`.